**Q: We run Sonnet 4.6 on Bedrock in Claude Desktop. A colleague told me Auto mode isn't offered for that model. Still true?**

That changed in Claude Desktop v6.28899.2 (2026-11-19). For third-party deployments, the release added Auto mode as a choice for Opus 4.6 and Sonnet 4.6 with Bedrock, Vertex AI, Foundry or a Claude apps gateway. People could pick it in Code, and in Cowork where `autoModeEnabled` is `true`.

Auto mode isn't the default on Opus 4.6 or Sonnet 4.6, so someone has to select it. If you want it gone, setting `autoModeEnabled` to `false` works, but it ends Auto mode on every model, not only these two.